**Migration note: continuation code written for Claude 4.5 needs a change on Claude 4.6 and later**

Teams that upgrade models often carry their stream recovery code along unchanged. In the Claude Messages API, one step of that code depends on the model generation.

First, it helps to know how a finished stream looks. A sample web search response from `claude-opus-5-6` ran from an introductory text block at index 0, through the search call and its results at indexes 1 and 2, to an answer that began at index 3 and ended with block 17. A `message_delta` event with `stop_reason` `"end_turn"` followed, and then `message_stop`. Network trouble, a timeout or another error can cut a stream off before that point.

On Claude 4.5 models and earlier, the client keeps what it received, places it at the start of a new assistant message in a fresh request, and streams the rest. This spares re-processing the entire response. In the Python SDK, with `prompt` as the original question and `partial` as the saved text:

```python
with client.messages.stream(
    model="claude-opus-4-5-20251101",
    max_tokens=1024,
    messages=[
        {"role": "user", "content": prompt},
        {"role": "assistant", "content": partial},
    ],
) as stream:
    for text in stream.text_stream:
        print(text, end="", flush=True)
```

That assistant-message form applies only up to Claude 4.5. For Claude 4.6 and later, the saved text moves into a user message with an instruction to continue:

```python
continuation = {
    "role": "user",
    "content": f"Your previous response was interrupted and ended with {partial}. "
               "Continue from where you left off.",
}
```

Two limits also apply. Resumption starts from the most recent text block, because tool use and thinking blocks cannot be partially recovered. An interrupted stream that used structured outputs or strict tools is discarded, and the request is sent again.